**Q: I've built plenty of chat backends. In Deal Desk, are chat messages, outcome definitions and tool approvals all sent through one method?**

Yes, all three go through one method and differ by event type. Anthropic's Deal Desk workshop uses the Claude Managed Agents method `sessions.events.send` for each of them. A chat message is a `user.message` event, defining an outcome is a `user.define_outcome` event, and confirming a gated tool call (one that needs the user's approval) is a `user.tool_confirmation` event. The first two belong to exercise 3, in `app/api/steer/[id]/route.ts`. Tool confirmation is exercise 6, in `app/api/confirm/[id]/route.ts`.